Before lunch, Aiko started a long refactoring job that Claude Code runs in the background. Back at her desk, she wants to send a follow-up from the terminal and wonders whether asking for the latest conversation will reach that job.

The answer depends on whether the job is done. On Claude Code v2.1.257 or later, the `--continue` flag, which continues the most recent conversation, opens a background session that has finished. A background session that is still running is not opened by `--continue`.

Once the refactoring has completed, she can run this in non-interactive mode (`claude -p`):

```bash
claude -p "List the files you changed" --continue
```

While the background session is still working, that command does not open it. To reach the session this way, Aiko needs v2.1.257 or later and has to let the job finish first.